**Controlling a scheduled deployment**

A Claude Managed Agents scheduled deployment, which runs an agent on a cron schedule, stays under the developer's control after it is set up. It can be paused, resumed, or archived at any time. Extra runs can also be triggered on demand, in addition to the scheduled ones. Anthropic described these controls when it announced the public beta on June 9, 2026.